Two habits for directing older Claude Opus models have replacements on Claude Fable 5.2. The first is writing the opening words of the assistant's answer, known as a prefill. Messages API code from Claude Opus 4.5 or earlier moves that intent into system prompt instructions. The second is regenerating the history whenever the instructions change, for example when a support bot switches to a new set of rules midway through a chat. Code from Claude Opus 4.7 or earlier handles that case by sending a mid-conversation system message.